**Request header limit for Claude custom connectors**

Request headers on a Claude custom connector are capped at four. A custom connector is a remote MCP server that you add to Claude by URL, and a request header is a fixed value, such as an API key, that Claude sends on every request to it. You enter the headers one after another in the **Add custom connector** dialog, repeating the name and value steps for each, and click **Add** to save.